A parish newsletter volunteer has unpacked a Word file into a folder and is staring at a list of unfamiliar files. He wants to know where the article text is, where a reader's margin remarks went, and where the photo of the summer fair is kept.

The docx skill in Anthropic's claude-agent-sdk-demos repository lists the key locations inside an unpacked `.docx` file, which is essentially a ZIP archive of XML files and other resources. The main document contents, including his article text, are in `word/document.xml`. The margin remarks are comments, and `word/comments.xml` holds the comments that document.xml refers to. The fair photo is in `word/media/`, the folder for embedded images and media files. The skill produces such a folder with this command:

```bash
python ooxml/scripts/unpack.py <office_file> <output_directory>
```